Claude Managed Agents has a HIPAA status of "Not eligible." The status extends to all sub-features of Managed Agents. Dynamic workflows, the beta feature that lets an agent write programs that run many agents and start runs of those programs, is one such sub-feature, so it is not eligible for HIPAA either.